**A conversation before shutting down a test cluster**

Two engineers were retiring a Kubernetes install of self-hosted Claude Managed Agents, whose PostgreSQL database lived outside the cluster.

"I'll run `helm uninstall` on both charts," said the newer one.

"Not first," her colleague answered. "The dispatcher creates a sandbox for each session, and Helm won't stop those. They would only lose network access. Delete them ahead of the charts, and disable Argo CD's automated sync permanently, since it manages this deployment."

"We want the database again next quarter. Is it safe?"

"The uninstall doesn't touch it, but it destroys the Secrets that we need. Copy the password, the encryption key, and any earlier keys in `CMA_STORE__CREDENTIALS_ENCRYPTION_KEYS_RETIRING` out of `cma-server-db` and `cma-server-keys`. Look at our server values file too. With `earlierNames: true`, you have to find those Secrets under their earlier object names."

"Where are chart values explained?"

"In comments inside the release archive: `kubernetes/server/chart/values.yaml` covers the server, and `kubernetes/chart/values.yaml` covers the sandboxes."

After copying the session files they wanted, they ran:

```bash
kubectl -n cma scale deployment/cma-dispatcher --replicas=0
kubectl -n cma delete sandboxwarmpools --all
kubectl -n cma delete sandboxclaims --all
kubectl -n cma delete sandboxes --all   # on GKE
kubectl -n cma get sandboxes,pods,pvc
```

"Some `cma-egress` pods are still listed," she said after several repeats of the last line.

"Those stay until the next step. The sandboxes, their pods, and their volumes are gone, so finish it."

```bash
helm uninstall cma --namespace cma
helm uninstall cma-server --namespace cma-server
kubectl delete namespace cma cma-server
```